**Can sandboxed commands in Claude Code still edit `.claude` files in a directory I added to the session?**

Not since version 2.1.325. The Claude Code sandbox now refuses sandboxed writes to `.claude` settings, skills, agents, commands and hooks in added directories. The folder you launched from already had this protection, and added directories now match it.

The same release handles a side effect for git. When a sandboxed `git checkout`, `git stash` or autostash pull is unable to update protected files, such as those in `.claude`, Claude now gets a note about it.